**Who may submit a listing, by Claude plan**

Whether a person can submit a plugin or connector to Anthropic's directory depends on the plan. Developers on Pro, Max, or Ultra use their own account and have no role requirement. In a Team or Enterprise organization, submitting is open to an Owner. When an Enterprise Owner wants other members to submit too, the Owner gives them a custom role, set under **Organization settings > Roles**, that includes the **Directory** permission. Anyone lacking these roles needs to go to an Owner.